Who should hear about a failed verification of Anthropic's beta Access Transparency transparency log? Your Anthropic account representative, or Anthropic support (support.claude.com), and they should hear with the evidence intact, so hold on to the state file and the run's output. An outdated verifier is the single thing to exclude beforehand: a release unable to rebuild the newest leaf version can explain a run where all new events' inclusion proofs miss the signed root hash. Any other failure, or that one without this explanation, is a security finding. `axt-verify` signals these failures with exit status `1`.